To see whether edits to a Claude-powered app generalize, compare the score on cases read during tuning (train) with the score on held-out cases (test), one round after another. That comparison is the generalization-gap trajectory, and divergence between the two must be stated outright. The numbers sit in adjacent columns, alongside a single line describing each round's change and guardrail columns expressed with ratios to baseline. Together these make up the per-round table of a `/claude-api hillclimb` report.